The `ip_allowlist` object is what the Claude Admin API (beta) returns from both the read and the write of `/v1/organizations/ip_allowlist`. It has four fields: `type`, `ip_ranges`, `ip_ranges_version` and `enforcement`. An example with the allowlist on:

```json
{
  "type": "ip_allowlist",
  "ip_ranges": ["198.51.100.0/24", "203.0.113.0/24"],
  "ip_ranges_version": "09b7842f4c2732d8848f1d4c2fa72b037903aaa8568c48d3db55a3c7bed395a8",
  "enforcement": {
    "type": "enabled",
    "admin_access": { "type": "any_address" }
  }
}
```

When the allowlist is off, `enforcement` is `{ "type": "disabled" }`.